After a large merge, Leila faces a wall of red tests and one afternoon to work on them. She needs to know which failures matter and where to begin.

The test-failure analysis slash command for Claude Code in the command-development skill's `advanced-workflows.md` reference (plugin-dev plugin) gives an order of work once the test output is read. It first categorizes failures as flaky (random failures), consistent, and new versus existing. It then ranks them by impact (critical path vs edge case), frequency (always fails vs sometimes) and effort (quick fix vs major work). For each failure it produces a root cause hypothesis, a suggested fix approach and an estimated effort.

The command ends with an offer:

```markdown
Would you like me to:
1. Fix highest priority failure
2. Generate detailed fix plans for all
3. Create GitHub issues for each
```

With limited time, Leila can choose the first option.